`client.Beta.Messages.New` is the Go SDK method for Claude API requests that include the advisor tool, which is in beta. It takes `anthropic.BetaMessageNewParams`, and for the advisor tool the `Betas` field must list `anthropic.AnthropicBetaAdvisorTool2026_03_01`. The top-level `Model` is the executor, and the advisor model on the tool must be >= it.

```go
response, err := client.Beta.Messages.New(ctx, anthropic.BetaMessageNewParams{
    Model:     "claude-sonnet-5-6",
    MaxTokens: 4096,
    Betas:     []anthropic.AnthropicBeta{anthropic.AnthropicBetaAdvisorTool2026_03_01},
    Tools: []anthropic.BetaToolUnionParam{
        {OfAdvisorTool20260301: &anthropic.BetaAdvisorTool20260301Param{Model: "claude-opus-5-6"}},
    },
    Messages: []anthropic.BetaMessageParam{
        anthropic.NewBetaUserMessage(anthropic.NewBetaTextBlock("Plan a database migration")),
    },
})
```